**Getting nowhere with multiagent in Claude Managed Agents (beta). First I tried handing my worker agents to `sessions.create()`, then I added them to `tools[]`. Which one is closer?**

Neither, and both are common mistakes. The roster, which is the set of agents your coordinator can delegate to, doesn't belong on the session call, and its members aren't tools. It is configured through `multiagent`, a top-level field on the agent itself.

Remove the workers from `tools[]` and from your `sessions.create()` arguments, then set `multiagent` on the coordinator agent. You also have no delegation tool to define, since the coordinator is given delegation tools automatically and decides when to use them. Your client still creates one session that references the coordinator and reads one stream.